**Troubleshooting: Claude Code self-hosted runner and session start failures**

These entries apply to self-hosted environments, a public beta on Team and Enterprise plans in which a runner (`claude self-hosted-runner`) on your host executes Claude Code cloud sessions.

**The runner exits with `error: Failed to read environment secret file <path> (EACCES: permission denied, open '<path>')`.** One user created the owner-only secret file and a different user is running the runner. As the runner's user, recreate the directory and the file somewhere that user can write, in place of `/etc/claude`, then point `--environment-secret-file` at the new location. The location is flexible as long as the runner process can read it.

**The runner exits at startup with an error naming a directory.** It could not create or write to its base directory, so it did not register. If you omitted `--base-dir`, the directory is `/workspace`, which is usable only if it exists and is writable or the runner was started as root.

**A session fails to start with git's `could not read Username for` and your git host's URL.** The runner had no HTTPS credentials for that host. Either supply HTTPS credentials or, where the host already holds an SSH key, rewrite git URLs so that the clone goes over SSH. Then start the runner again and keep watching the failed session; don't create a new one. A session that has failed several times can take several minutes before the runner logs `Picked up session`.

**The runner takes the old failed session instead of a new one.** This can happen when you switch repositories without clearing the failure. Archive or delete the failed session first, start the runner again, and then start the new session with the other repository.